**Three-breakpoint caching pattern for an agent loop (Python)**

The three-breakpoint pattern caches an agent loop on the Claude API with explicit cache breakpoints, markers that end a cacheable prefix, on the system prompt, the first user turn and the newest user turn. In this Python code, `prompt` is the system prompt text and `history` is the conversation, with content stored as lists of blocks. Each request copies the history, marks the last block of the first and newest messages, then sends `system` and `messages` instead of `prompt` and `history`.

```python
system = [{"type": "text", "text": prompt, "cache_control": {"type": "ephemeral"}}]

messages = list(history)
for k in {0, len(messages) - 1}:
    *before, last = messages[k]["content"]
    messages[k] = {"role": "user", "content": [*before, {**last, "cache_control": {"type": "ephemeral"}}]}
```